Amazon Bedrock use in Claude Code involves more than model requests. Claude Code also sends its own requests to AWS, including the STS and SSO role-credential calls, model discovery, and the checks that the setup wizard runs. These requests rely on the same certificate configuration as Claude Code's API requests, so the configuration that resolves SSL certificate errors for the API also governs them.